Repeated 401 responses from Claude Platform's Admin API, even after a fresh `export`, call for a new sign-in. Use whichever `ant auth login` command you ran the first time, for example the `--admin` form below, and export again afterward:

```bash
ant auth login --profile admin --admin
export ANTHROPIC_AUTH_TOKEN=$(ant auth print-credentials \
  --profile admin --access-token)
```

Try the `export` line alone first, since it replaces an expired token. These steps come up because the `org:admin` access token stored in `ANTHROPIC_AUTH_TOKEN` has a short life and isn't refreshed there.